**Case study: auditing a trading assistant that also handles images**

A team evaluates a Claude trading assistant with `/claude-api build-eval`. Users ask for quotes, sometimes upload a screenshot of a portfolio, and sometimes receive a generated chart. The team wants a reviewer to be able to check any case from the report alone.

The first requirement is that both per-case files exist. Without `results.jsonl`, the report has no data for the variant. Without `traces/<id>_rep<k>.json`, the scores appear but there is no click-through to a transcript, so a surprising grade cannot be checked against what the app did.

The second requirement is a trace in the expected shape: a JSON list of turns. A quote lookup is recorded as three separate entries after the system and user turns:

```json
[
  {"role": "system", "content": "You are a helpful trading assistant."},
  {"role": "user", "content": "What's AAPL trading at?"},
  {"role": "tool_call", "name": "get_quote",
   "content": "{\n  \"symbol\": \"AAPL\"\n}",
   "thinking": "Need the current price."},
  {"role": "tool_result", "content": "{\"price\": 187.42}"},
  {"role": "assistant", "content": "AAPL is trading at $187.42."}
]
```

The escaped quotes show that the tool's arguments and its result are strings held in `content`. They are not nested objects.

The third requirement covers the images. The runner saves each one as a sidecar file and points to it through the structured `attachments` slot, which lets the report show it inline. Direction decides the location. The uploaded portfolio screenshot is an input, so its reference goes on the case's row in `results.jsonl`. The generated chart is an output, so its reference goes on the turn in the trace.